**Ads Creation & Copy - Automations.app: an overview**

Ads Creation & Copy - Automations.app is a plugin listed in the Claude marketplace at claude.com/marketplace/plugins/ads-creation-copy-automations-app. Its purpose is to create paid ads and to write ad copy, and it does this work with 12 ad creation skills. The starting material can take one of three forms: a website URL, an offer, or a brand kit.

The marketplace listing names the advertising destinations that the plugin drafts for. Meta Ads are covered for both Facebook and Instagram. For Google Ads, the format named is the responsive search ad. TikTok Ads, LinkedIn Ads, and YouTube Ads complete the set, so five ad platforms appear in the listing in total, with Meta accounting for two social networks.

The listing also describes the creative pieces that the plugin produces. On the writing side, these are headlines, hooks, and CTAs (calls to action, the words that ask a reader to take a step). On the design side, the plugin develops ad concepts in two formats, static and carousel. For video, it scripts UGC ads, where UGC stands for user-generated content.

One condition of use is stated plainly in the listing for Ads Creation & Copy - Automations.app: no ad account is required.